Mei edited a YAML file to fix a mistyped hostname, but Claude sessions at her logistics company still can't reach the shipping API with their token. The file is the secrets file of Claude Code's self-hosted Agent Proxy, which lists each stored credential and its allowed hosts. The proxy reads it only at start, so an added or corrected entry needs two steps: put the new file in place, then restart.

On a Linux VM:

```bash
sudo install -m 640 -o root -g agent-proxy secrets.yaml /etc/agent-proxy/secrets.yaml
sudo systemctl restart agent-proxy
```

In Kubernetes, she replaces the ConfigMap that holds `secrets.yaml`, runs `kubectl rollout restart` on the proxy's Deployment, and waits for the rollout. A file that doesn't parse keeps the proxy from starting, and a long outage can end running runners, so she confirms right away that `/readyz` answers 200.